# Which key can list Plugin versions, and for which organization?

Three questions settle whether a key works with List Plugin Versions (`GET /v1/organizations/plugins/{plugin_id}/versions`) in Anthropic's Plugins API.

**Is the organization eligible?** It must be a Claude Enterprise organization. A Claude Platform (Claude Console) organization has no access to the Plugins API, and enabling HIPAA readiness also rules an organization out.

**Does the key carry an accepted scope?**

| Credential | Scope | Condition |
|---|---|---|
| Admin API key | `read:plugins` | None |
| Admin API key | `read:org_audit` | None |
| Compliance Access Key | `read:compliance_org_data` | Only while the Compliance API is enabled |

**Whose Plugin are you reading?** The `organization_id` query parameter governs this.

- To read a child organization of a parent, pick a `read:org_audit` or `read:compliance_org_data` key that was created for all of the parent organization's linked organizations. Setting `organization_id` to the child makes the request read that child in place of the organization the key was created in. The child can be named by UUID or by its ID with the `org_` prefix.
- Every other key, a `read:plugins` key included, is confined to its own organization. It may send its own organization's ID in `organization_id`, and naming a different organization produces a 404.
- When a key has no organization of its own, `organization_id` stops being optional and belongs on each request.

A team that reads only its own organization's Plugins can therefore use an Admin API key with `read:plugins`, while reading across child organizations calls for one of the two other scopes on a key created for all linked organizations.